A backend engineer has read an AI-drafted review, agrees that the author must fix two problems before merging, and wants to know what gets sent to GitHub when he says yes.

In the anthropics/claude-cookbooks repository, the `review-pr` slash command posts through the GitHub CLI once the user confirms:

```
gh pr review $ARGUMENTS --body "YOUR_REVIEW_BODY" --approve|--request-changes|--comment
```

Here `$ARGUMENTS` is the PR number or URL, and `YOUR_REVIEW_BODY` is a placeholder for the review text. The three flags are alternatives, and Claude uses the one that matches the user's choice:

- `--approve` for APPROVE
- `--request-changes` for REQUEST_CHANGES
- `--comment` for COMMENT only

Because the engineer wants fixes, he chooses REQUEST_CHANGES, and the call becomes:

```
gh pr review $ARGUMENTS --body "YOUR_REVIEW_BODY" --request-changes
```